**Exceptions to the standard cloud account linking flow for Claude? Short list, please.**

There are two. Normally you create a linked cloud account by entering its ID in Anthropic's Verification Portal, but these cases go another way:

1. **Claude in Microsoft Foundry, with your own customers.** If your customers use Claude through your product there, don't link the Azure subscription yourself. Your Anthropic account team links your Foundry organization instead.
2. **Amazon Bedrock, with EFS or ZDR.** To get Enterprise Frontier Safeguards (EFS) or zero data retention (ZDR) on Bedrock, start the link from AWS.

Check both before you begin, since only Anthropic can unlink an account.